**Q: Something I can't work out about multi-agent-swarm: the settings file has a PR number in it, but the pull request doesn't exist when the agent starts. How is that handled?**

With a placeholder and a later edit. During swarm launch, the multi-agent-swarm Claude Code plugin's `commands/launch-swarm.md` writes the settings file with a heredoc, using `pr_number: TBD` and `enabled: true` as initial values:

```bash
cat > "$WORKTREE_PATH/.claude/multi-agent-swarm.local.md" <<EOF
---
agent_name: $AGENT_NAME
task_number: $TASK_ID
pr_number: TBD
coordinator_session: $COORDINATOR_SESSION
enabled: true
dependencies: [$DEPENDENCIES]
additional_instructions: "$EXTRA_INSTRUCTIONS"
---

# Task: $TASK_DESCRIPTION

$TASK_DETAILS
EOF
```

After the pull request is created, `sed` rewrites the `pr_number` line into `temp.md`, and `mv` moves that file over the settings file:

```bash
sed "s/^pr_number: .*/pr_number: $PR_NUM/" \
  ".claude/multi-agent-swarm.local.md" > temp.md
mv temp.md ".claude/multi-agent-swarm.local.md"
```